Claude Code, Anthropic's agentic terminal tool, is set up in two steps in the October 27, 2025 article "How to integrate APIs seamlessly." The first step installs it with npm:

```
npm install -g @anthropic-ai/claude-code
```

The second step launches it inside the project:

```
claude
```

The article gives these commands where it discusses integrations that span multiple services or need comprehensive error handling across a codebase.